**Reference: Loomi Connect Read Access and Tool Names**

Loomi Connect is the Claude marketplace plugin for Bloomreach Marketing and Search accounts. This reference sets out what Claude can read through it and groups many of its tool names.

**Scope of read access.** In Marketing and analytics, Claude can read projects, customers and events, segmentations, campaigns, scenarios, reports, catalogs, and related configuration. In Search, it can read merchandising, catalogs, categories, and performance data.

**Customer data tools.** Five tools carry "customer" in their names:

- `get_customer_prediction_score`
- `get_customer_properties`
- `get_customer_property_schema`
- `get_customer_recommendations`
- `get_customer_schema`

**Discovery and autosuggest tools.** Seven tool names begin with `get_discovery_`, and one concerns autosuggest:

- `get_autosuggest_results`
- `get_discovery_api_requests`
- `get_discovery_brand_performance`
- `get_discovery_category_performance`
- `get_discovery_category_performance_table`
- `get_discovery_experiment_report`
- `get_discovery_media_rule`
- `get_discovery_multi_slot_customizations`

**Other tools.** Loomi Connect also provides the following, whose names refer to reports, EQL, the campaign calendar, catalogs and the cloud organization, together with `call_tool`:

- `calculate_report`
- `estimate_eql_cost`
- `execute_analytics_eql`
- `get_campaign_calendar`
- `get_catalog_usages`
- `get_cloud_organization_details`
- `call_tool`

Two names that are easy to confuse are `get_discovery_category_performance` and `get_discovery_category_performance_table`, which are separate tools. The same applies to `get_customer_schema` and `get_customer_property_schema`, and to the pair `estimate_eql_cost` and `execute_analytics_eql`.